**Worked example: a new publisher uses the Beehiiv plugin**

Suppose that a writer is starting a gardening newsletter on beehiiv, the newsletter, podcast and community platform, and adds the Beehiiv plugin from the Claude plugin marketplace. The writer has a logo, an outline and no published posts. Four of the plugin's components fit the tasks that follow.

*The first post.* The writer supplies the outline, and draft-post writes a new beehiiv post draft in the publication's own voice. A first post is one of the cases that the listing names, as is a new issue. Notes, a transcript, a link or a topic would also have served as input.

*The branding.* Given the logo, brand-newsletter sets the post theme, the post template theme and the footer to match the publication's brand colours and style. A site URL or colours provided by the writer are the alternatives to a logo.

*The website.* For a distinctive look that suits the newsletter's subject, audience and voice, the writer turns to design-website. The writer reviews a palette and type plan, from which the look is applied to the draft.

*The welcome series.* Later, with a welcome series running as a beehiiv automation, the writer asks how it is performing. That question belongs to automation-dropoff, which finds where subscribers disengage or leave and explains why.

The plugin's listed scope is wider than these four tasks. Besides drafting and editing posts and setting up automations, it covers managing subscribers and segments, scheduling podcast episodes, moderating communities and reading analytics.